`httpx2.alias_httpx()` is a function in `httpx2`, the maintained, API-compatible fork of `httpx` that version 1.x of the `anthropic` Python SDK uses as its HTTP layer. Once it has been called, `import httpx` resolves to `httpx2` and `import httpcore` resolves to `httpcore2` everywhere in the running process. An application upgrading from 0.x can therefore leave its other import statements untouched.

```python
import httpx2

httpx2.alias_httpx()

import httpx  # now the httpx2 module: httpx.Client is httpx2.Client
```